In code review at a company that builds a CAD-documentation assistant, a pull request automates linking the company's own storage to Anthropic's safeguards program. The script fills in a user profile ID when registering the storage, and it runs every encryption-key step from start to finish.

The reviewer should ask for two changes. When a company connects its own bucket for Enterprise Frontier Safeguards (EFS) through the Admin API on Claude Platform, it follows the steps for customer-owned storage with these settings:

- **Registering the bucket:** send no user profile ID.
- **Creating and validating the key:** if a customer-managed key is used, stop before the attach step.

Attaching a customer-managed key is permanent, so the script should end its key handling after validation at this stage. It also needs a credential from the "Authenticate your requests" procedure, not the one for onboarding calls.